So that a bot joins its meeting once authentication succeeds, the Zoom plugin's Linux example calls `JoinMeeting()` from the callback `OnAuthenticationComplete`. That callback is wrapped in an `AuthServiceEventListener` and registered through `SetEvent` on an `IAuthService`, which the code obtains with `CreateAuthService(&m_pAuthService)` after including `auth_service_interface.h`. The JWT itself travels in the `jwt_token` field of an `AuthContext`, and the Zoom Meeting SDK for Linux call that submits it is `SDKAuth`:

```cpp
AuthContext param;
param.jwt_token = token.c_str();
m_pAuthService->SDKAuth(param);
```